**Decision guide: does the RavenDB plugin for Claude fit the job?**

The RavenDB plugin in the Claude marketplace is, by its listing's description, an MCP diagnostics server that runs locally and only reads. MCP, the Model Context Protocol, lets an AI agent call the tools that such a server provides. The cases below match common needs against what the listing says.

**The goal is to examine the state of a RavenDB deployment.** The plugin fits. After it is pointed at a cluster, the agent can inspect the state of the cluster, its databases, indexes, tasks, storage, and performance.

**The investigation depends on logs or a support package.** Both are in scope. The listing names logs and support packages among the things that the agent can inspect once the server has a cluster to work with.

**The agent needs to look at data.** The listing includes read-only data in the server's reach, so the agent can view it without write access.

**The goal is to change something, such as an index or stored data.** The plugin is not described as doing that. It is presented as a read-only server for diagnostics.

**The output may involve connection strings.** In the JSON that the RavenDB server returns, connection-string secrets are masked. A task that requires the agent to read the secret value from a connection string therefore does not suit this plugin. The listing's masking claim is specific to connection-string secrets and mentions no other kind of value.